A data engineer swapped a deprecated endpoint for its replacement in one afternoon. The next morning the weekly call-volume report has empty columns, and the operations manager wants to know why.

If the move was from Zoom Phone's `call_logs` to `call_history`, the problem is a common one. The phone reference in the Zoom plugin for Claude (partner-built, in the anthropics/knowledge-work-plugins repository) lists missing fields and broken call analytics pipelines as frequent complaints after this migration. It says to treat the change as a schema migration, not a drop-in endpoint swap. The engineer should build a mapping layer from legacy fields to the current call history and call element fields, and persist both legacy and new IDs during the transition so that records can be reconciled. Downstream reports that assumed removed fields, possibly including the weekly one, need updating.